# Three settings compared: credential encryption in self-hosted Claude Managed Agents

With `store.backend: postgres`, a self-hosted Claude Managed Agents server stores credentials in its database. Three settings govern their encryption, and all three apply only to that backend.

| Setting | Role | Default | Allowed in the settings file? |
| --- | --- | --- | --- |
| `store.credentials_encryption_key` | Encrypts stored credentials | None | No |
| `store.credentials_encryption_keys_retiring` | Earlier keys, still usable for decryption during a rotation | None | No |
| `store.allow_unencrypted_credentials` | Permits startup with no key | `false` | Yes |

**The current key** is 32 random bytes encoded in base64 and passed as `CMA_STORE__CREDENTIALS_ENCRYPTION_KEY`. Both the Docker Compose install and the Kubernetes install set it. It is environment only, so writing it into the YAML file prevents startup. Losing or overwriting your only copy loses the credentials that it encrypted.

**Retiring keys** go in `CMA_STORE__CREDENTIALS_ENCRYPTION_KEYS_RETIRING`, which is also environment only. They keep older data readable while you rotate to a new key. The setting can't stand alone, because it needs a current key as well.

**The opt-out**, `CMA_STORE__ALLOW_UNENCRYPTED_CREDENTIALS`, is the only way to start a server that has no key. With `true` and no key, credentials are written to the database as plain text. The opt-out doesn't cover four situations, in which a key remains necessary:

- The database has had a key at any time.
- The deployment runs on Docker Compose.
- `git.allowed_hostnames` is set.
- OAuth credentials are stored without a secret manager.

On Kubernetes, the Secret holding the server's keys must contain a `CMA_STORE__CREDENTIALS_ENCRYPTION_KEY` entry, even if it is empty.